**How do I make sure Claude's JSON matches my schema?**

*My system prompt says "reply in JSON with these fields," and I validate every reply by hand. I assumed careful prompting was the best the Claude API could offer.*

There's a dedicated feature for this, called structured outputs. It gives you guaranteed JSON from Claude, validated against a schema, which is the definition of the shape your data must have. With structured outputs, the response follows that schema.

Describing a format in the system prompt is the approach for other kinds of output format, and such an instruction doesn't guarantee how the response starts, so your code has to check the text. When the thing you need from a Messages API request is JSON that follows a schema, choose structured outputs.